Building AI agents on AWS, deploying them and then keeping them running is the stated purpose of one plugin in the Claude plugin marketplace. According to its listing, the plugin supplies skills for each of those stages, including tool connections, agent memory, evaluation and hardening for production. That plugin is named AWS Agents, and its marketplace page is claude.com/marketplace/plugins/aws-agents.